Interleaved thinking and fine-grained tool streaming were two Claude API betas from mid-2025, and each had its own beta header. Interleaved thinking launched on May 22, 2025 and let Claude think in between tool calls. Its header was `interleaved-thinking-2025-05-14`. Fine-grained tool streaming followed on June 11, 2025 and let Claude stream tool use parameters without buffering or JSON validation. Its header was `fine-grained-tool-streaming-2025-05-14`. Both header strings end in `2025-05-14`, although the two features launched on different, later dates.